Last week a researcher named Lars ran `/tui fullscreen` on his lab workstation and saved his preference. One launch then failed to start properly, and Claude Code has opened in the older display style ever since, as though his choice no longer counts.

This is how Claude Code responds to a failed fullscreen start. It turns off fullscreen rendering, a research preview, on that machine and starts in the classic renderer. In that state it doesn't honor the saved `tui` setting, which is the value that `/tui fullscreen` writes.

The `CLAUDE_CODE_NO_FLICKER` environment variable is still honored after such a failure. To try fullscreen again, Lars can start Claude Code this way:

```bash
CLAUDE_CODE_NO_FLICKER=1 claude
```